**The rate gap between orchestrator and workers**

At $10.00 per million input tokens and $50.00 per million output tokens, the planning model costs five times the workers' $2.00 and $10.00. Cache reads are much closer, at $0.25 against $0.20 per million tokens. These are the rates that the Claude Cookbook orchestrator-pattern notebook, published July 2, 2026, listed for `claude-fable-5-1` (the higher figures) and `claude-sonnet-5-5` (the lower ones). Its Managed Agents team assigns Fable to the orchestrator role and Sonnet to the search workers that do the token-heavy reading.